**Admin on Claude Team here. Where are the chat sharing controls, and is it safe to flip the main switch off for a week and then back on?**

On Team and Enterprise plans, go to Organization settings > Data and privacy and find the Sharing section. Share chats is the main switch that turns chat sharing on or off for the organization. The other two settings, Share chats with everyone in your organization and Share chats externally, apply only while it is on.

A temporary pause has a lasting side effect. Turning off Share chats also turns off Share chats externally, and people outside your organization don't get their access back afterward.